The head of research at an asset manager worries that automated analysis only skims the obvious documents and fills gaps with guesses. Hebbia's July 2026 testing of Claude Fable 5 bears on that worry. On open-ended analysis, Claude Fable 5 reasoned from a wider cross-section of the data and reached conclusions that Hebbia's team thought were worth a closer look. Joe Renner, a researcher on Hebbia's applied AI team, traced this to how the model holds a long task together. In his account, Claude Fable 5 keeps every part of a request in view, prompts its own sub-agents and tools so that the right facts come back, and grounds each claim in the source rather than inferring it. Hebbia builds research and diligence software for financial professionals.